**Can our directory groups decide who gets which access level in Claude for Government, so I don't have to set it user by user?**

Yes. As an organization owner, open the Group mappings page in the Claude for Government organization admin portal. Once your tenant has a SCIM connection (automatic provisioning from your directory), your directory groups are listed there, and you can map each one to a seat tier, which sets a user's Claude models and usage limits, and to a role, which sets whether they can access the admin portal. From then on, group membership drives both automatically. The list you pick from includes every group synced to the tenant, but any mapping you create affects only members of your own organization.